While working on the toolset code in the Anthropic SDK for TypeScript, Lucía finds a new way that things can go wrong and must decide how to raise it. She considers throwing a general error with a custom message, or writing a small function that assembles the error for her.

Either choice would draw an Important finding under `REVIEW.md` in anthropics/anthropic-sdk-typescript. In that repository, each SDK-defined toolset failure has a subclass in `src/lib/internal/toolsets/errors.ts`. The repository's own review rules therefore flag a new SDK-defined toolset failure that is thrown as a plain `ToolError` or a plain `ToolsetUsageError`. They also flag one that is built by a helper function instead of its own class.

Lucía follows the existing pattern. She opens `src/lib/internal/toolsets/errors.ts`, adds a subclass dedicated to the new failure, and throws that class where the failure occurs.